**Q: I assumed I couldn't write my own cron schedule for a local routine in Claude Desktop. Is that right?**

That assumption is out of date. Claude Desktop v1.15962.0, released on 2026-06-25, added support for custom cron expressions when scheduling local routines in the Code tab. From that version on, you could supply your own cron expression as the schedule for a local routine. The change was reported for local routines specifically and was listed under the Code tab. If you can't enter a cron expression while scheduling one, check that your app is at v1.15962.0 or later.